A workspace's spans can begin arriving at a telemetry destination right after a `DELETE` call, which looks backwards until the list type is considered. If the destination's workspace list is of the `exclude` kind, dropping a workspace from it lifts the exclusion, and exporting starts for that workspace. The call responsible is Remove a Telemetry Destination Workspace, a beta Claude API endpoint. On an `include` list, that same request stops the spans.